Code that gives Claude a token budget for extended thinking has to change before it can target Claude Sonnet 5.5. That model is steered by an effort level (`"low"`, `"medium"`, `"high"`, `"xhigh"` or `"max"`) and decides on its own how much to think for each request, a mode known as adaptive thinking. The form to remove is `{"type": "enabled", "budget_tokens": N}`, which is not accepted on this model. A working Anthropic Python SDK request reads:

```python
response = client.messages.create(
    model="claude-sonnet-5-5",
    max_tokens=16000,
    thinking={"type": "adaptive"},
    output_config={"effort": "xhigh"},
    messages=messages,
)
```